**Developer Briefing: Moving to Claude Opus 5.6 or Claude Sonnet 5.6 on the Claude Platform**

*Background.* Anthropic's changelog announced Claude Opus 5.6 and Claude Sonnet 5.6 as available and presented them as improvements on Claude Opus 5.5 and Claude Sonnet 5.5 in coding and professional work. This briefing covers what a developer on the Claude Platform finds unchanged and what behaves differently.

*Model IDs.* A model ID is the string that selects a model on the Claude Platform. The two IDs are:

```
claude-opus-5-6
claude-sonnet-5-6
```

*Prices.* Input tokens and output tokens cost the same as they do on the 5.5 models.

*Changes that affect both models.* There are two:

- Structured outputs, which are responses requested in the shape of a schema, no longer come with a guarantee that the result matches that schema. Code that relied on the guarantee should check each response itself.
- Thinking summaries, the summaries of the model's thinking, no longer stream. An interface that displayed them as they arrived will not receive them that way from Opus 5.6 or Sonnet 5.6.

*A change specific to Sonnet 5.6.* Anthropic stated that thinking is now always on in Claude Sonnet 5.6. An application written on the assumption that a Sonnet request runs without thinking needs review before it moves to `claude-sonnet-5-6`.

Sonnet 5.6 therefore carries three behavior changes in total: the two shared ones and always-on thinking.